**Exercise with solutions: three overnight jobs on Claude Haiku 4.5 or Claude Haiku 5.5**

A publisher has three jobs to run. For each, decide whether Claude Haiku 4.5 fits. MTok means one million tokens.

**Job A: write text descriptions for product photos, using 40 MTok of input and 8 MTok of output in total.**
It fits, because Claude Haiku 4.5 takes text and images and returns text. At $1 / MTok input and $5 / MTok output, the bill is $40 + $40 = $80. The Batch API's 50% discount on input and output brings that to $40. If the job also used prompt caching, the rates per MTok would be $1.25 for a 5-minute write, $2 for a 1-hour write and $0.10 for a read.

**Job B: send a 400K-token archive in one request and get a 100K-token digest through the synchronous Messages API.**
It fails twice. The context window of Claude Haiku 4.5 is 200K tokens (around 150k words), and its synchronous max output is 64K. Claude Haiku 5.5 has 1M of context and 128K max output. It is priced from $0.10 / $0.50 per MTok, uses adaptive thinking with default effort `medium` where 4.5 uses extended thinking, and moves the reliable knowledge cutoff from Feb 2025 to Jun 2026.

**Job C: generate a 250K-token catalog in a single response.**
Neither model's synchronous limit reaches that far. The Message Batches API permits up to 300k output tokens with the beta header `output-300k-2026-03-24` on Claude Haiku 5.5, Sonnet 4.6, Sonnet 5, Sonnet 5.5, Opus 4.6, Opus 4.7, Opus 4.8, Opus 5 and Opus 5.5. Claude Haiku 4.5 is not listed, so the Haiku option is 5.5.